An agreement that leaves liability uncapped, or has no limitation of liability clause at all, is serious enough to escalate. So is one with broad one-sided indemnification and no cap, one that assigns pre-existing IP, or one that offers no Data Processing Agreement (DPA) although personal data is processed. Unreasonable non-compete or exclusivity terms qualify, as does a problematic governing-law jurisdiction combined with mandatory arbitration. These six cases are the RED (Escalate) examples in `/review-contract`, a skill in the Legal plugin of Anthropic's knowledge-work-plugins repository.